An online shop's order-lookup bot does short jobs, so its developer asks Claude to stay within 10,000 tokens per job. The request fails with a 400 error.

The value is below the floor for a task budget, the beta Messages API feature (header `task-budgets-2026-03-13`) that gives Claude an advisory token total for a full agentic loop. The minimum accepted `task_budget.total` is 20,000 tokens, and smaller values return a 400 error. Switching from Claude Opus 5.6 to Claude Haiku 5.5 won't help, because the minimum is the same on every supported model. The smallest valid setting in Python is:

```python
output_config = {"task_budget": {"type": "tokens", "total": 20000}}
```

If the shop needs a hard limit on generated tokens for each request, the separate `max_tokens` parameter provides it.